After switching off **Generate memory from chats** in Claude's settings, Dev, a high school chemistry teacher on the Free plan, noticed that the look-back on his lesson-planning habits had vanished. He assumed it had been erased.

What disappeared is his Claude monthly recap, the usage summary on the Reflect page, which only appears when memory is turned on. Turning memory off hides stored recaps without deleting them. A Claude data export includes saved recaps even when the Reflect page doesn't show them, and having memory off is one such case. Dev can leave memory off, export his data on the web or in Claude Desktop, and find the saved recaps there. Any recap he deleted himself won't be in the export. Recaps exist on Free, Pro, Max, and Ultra plans, and not on Team or Enterprise.